**I pressed Ctrl + C in Claude Code and the whole thing quit. I thought it just cleared what I was typing. Is that a bug?**

That's intended behavior. **Ctrl + C** in Claude Code does one of two things depending on the state of the prompt: it cancels the current input, or, when the prompt is empty, it exits Claude Code. Most likely your prompt was already empty when you pressed it. To get back, `/resume` (alias `/continue`) reopens a previous session so you can carry on where you left off. When the goal is to stop Claude in the middle of a response, use Esc. Small differences between terminals and IDEs exist, and `?` displays the shortcuts for yours.